**Timeline: two workers and one expiring Zoom token**

The `TokenBroker` class, an example in the Zoom plugin's distributed meeting fallback reference (anthropics/knowledge-work-plugins), hands out a shared Zoom access token from a cache and refreshes it under a distributed lock. The sequence below follows two workers that call `getToken()` at nearly the same moment. The figures for remaining lifetime and `expires_in` are illustrative.

1. **Both workers read the cache.** Each looks up `zoom:s2s-token`. Had the token shown more than 60 seconds of life, each would have returned it immediately. Here it has 45 seconds left, so both move on to a refresh.
2. **Worker A wins the lock.** It acquires `zoom:s2s-token:refresh` with a time-to-live (TTL) of 10,000 ms and calls `fetchToken()`.
3. **Worker B is refused the lock.** It sleeps 200 ms and reads the cache again. On this second read the bar is lower: a token with more than 30 seconds remaining is accepted. The old token, at roughly 45 seconds, would pass, and so would a new one that A had already written. If neither condition held, B would throw `token_refresh_lock_contention`.
4. **Worker A stores the new token.** It saves `accessToken` and `expiresAtMs`, then writes the entry:

```ts
const value = {
  accessToken: fresh.access_token,
  expiresAtMs: Date.now() + fresh.expires_in * 1000,
};
await this.cache.put('zoom:s2s-token', value, Math.max(60, fresh.expires_in - 90));
```

The cache entry lives 90 seconds less than the token, with a floor of 60 seconds. An `expires_in` of 3600 gives a cache TTL of 3510 seconds, while an `expires_in` of 120 gives 60.

5. **Worker A releases the lock.** The release sits in a `finally` block, so `zoom:s2s-token:refresh` is freed even when `fetchToken()` throws.